An OpenTelemetry collector may rely on a fixed header to route data or to tell tenants apart. Claude Desktop on 3P (third-party deployments) covers that need, from version 1.2581.0, with a name → value object of static headers. Tokens and other secrets must stay out of that object, since authentication has two keys of its own: Collector authentication (`otlpAuthMode`) and the OTLP headers helper script (`otlpHeadersHelper`). The key for the static routing and tenant headers is `otlpHeaders`, labeled "OTLP headers".